Amara, a marketing consultant, has to wire up a multi-step onboarding sequence for a client and define tricky audience rules. She worries that an AI assistant will work from outdated knowledge of the platform, or propose things the client's subscription doesn't include.

The Customer.io connector for Claude addresses this with two kinds of guidance. Skills are kept current on the server, and Claude reaches them with the tools `cio_skills_list` and `cio_skills_read`. Schema lookup is available through `cio_schema`. Together they guide Claude through complex work such as automation wiring, segment conditions, and email design. The guidance is scoped to the plan of the Customer.io account, so what steers Claude on Amara's onboarding sequence matches the plan that her client has.